**The token request's JSON body in Python**

The token request body in Sign in with Claude (beta) has seven fields when the app authenticates with a client assertion, a short-lived JWT from its identity provider. With httpx in Python:

```python
response = httpx.post(
    "https://auth.claude.com/v1/oauth/token",
    json={
        "grant_type": "authorization_code",
        "code": code,
        "code_verifier": stored["code_verifier"],
        "redirect_uri": REDIRECT_URI,
        "client_id": CLIENT_ID,
        "client_assertion_type": "urn:ietf:params:oauth:client-assertion-type:jwt-bearer",
        "client_assertion": client_assertion(),
    },
)
```

`stored` holds values saved when the sign-in began, and `client_assertion()` reads the JWT from a file. Substituting this call for an authentication library's own token request might make the library skip security checks.